**Checking whether the app reaches the download host**

*How can I tell if Claude Desktop on 3P can actually get to downloads.claude.ai? And does a check mark mean the network is fine?*

Generate a diagnostic report on the affected device with **Help → Troubleshooting → Generate Diagnostic Report**, click **Export to file**, and open `reachability.txt` inside the saved `.zip` file. Find the line for `downloads.claude.ai` and read its first character:

- `✗` means the app's request failed.
- `✓` means the app got some answer.

A `✓` does not clear the network. The answer can come from a proxy, so the mark doesn't show that files arrive complete. Claude Desktop on third-party (3P) can therefore show `✓` for that host while the workspace or Claude CLI download still fails.